**Showing Claude Sonnet 5.5 its remaining budget while users can interrupt**

Telling the model how many tokens remain after each tool result carries a risk when people can send messages mid-turn: Claude Sonnet 5.5 may start treating those messages as prompt injection, ignoring them or asking for confirmation. For that reason, interactive sessions should not carry a countdown of your own after tool results. A similar countdown exists that hasn't been seen to trigger this, added by task budgets (in beta). Still, when the behavior turns up with a task budget active, test the session with the budget removed.